**What an omitted policy means on Amazon Bedrock**

A permission policy in Claude Managed Agents governs whether a tool call runs unchecked (`always_allow`), waits for your approval (`always_ask`), or is judged by the server, which allows it, denies it or asks you (`auto`). The feature is always on in the Managed Agents API, so a toolset declared without a policy still has one: the default. Which default applies depends on the platform.

Four platforms offer permission policies for all Managed Agents models: the Claude API, Claude Platform on AWS, Claude Models on Google Cloud (Anthropic managed), and Amazon Bedrock. The status is beta on each of them and on every model.

In the API, the agent toolset and custom tools default to `always_allow`, and MCP toolsets default to `always_ask`. Amazon Bedrock departs from this for toolsets. When a request sends an agent toolset or an MCP toolset with no permission policy, Bedrock assigns `auto`, and where `auto` isn't available it assigns `always_ask`.

Consider an agent that declares `agent_toolset_20260401` and sets no policy. On the Claude API, a `bash` call runs without a check. On Amazon Bedrock, the same call might be denied, or it might evaluate to `ask` and wait for a `user.tool_confirmation` event. An MCP toolset shifts too: on the Claude API each call waits for approval, while on Bedrock under `auto` the server may allow or deny a call without asking.

To state the agent toolset's policy explicitly, set `default_config.permission_policy` when you create the agent.